**Q: Some agent view rows start with "Needs input ·" and in another view they don't. Bug?**

It's intended, and it depends on how the list is grouped. Agent view is Claude Code's screen for background sessions, opened with `claude agents` and in research preview. When the list is grouped by directory, each row's summary begins with the session's state as a colored word:

```text
Needs input · double jump or wall climb?
```

The default grouping is by state. There, headers such as Needs input, Working, and Completed already name the state of the rows beneath them, so each row carries only the summary text. The same session would simply read "double jump or wall climb?" under the Needs input header.